Exponential backoff with retry logic is the recommended way to handle `429 Too Many Requests` from Claude in Microsoft Foundry. The error means the application has exceeded its rate limit. With exponential backoff, the application waits before resending the rejected request and multiplies the wait after each further rejection. This logic belongs in your own application.